**Showing a message to every Claude Code user in an organization**

When an organization needs all of its Claude Code users to see a message, such as a reminder during a move from Claude Console to Claude Enterprise, it writes the text as strings in a JSON array and assigns that array to the managed setting `companyAnnouncements`. Delivered as a server-managed setting, the configuration is fetched at startup by each client signed in to the organization, and clients poll hourly for updates. Two sample messages:

```json
{
  "companyAnnouncements": [
    "We have moved to Claude Enterprise.",
    "Use /login to switch accounts."
  ]
}
```